A description in everyday words is enough for Claude to arrive at Candid's taxonomy terms. If a user asks for highly transparent nonprofits that work on food access in Seattle, Claude determines the geographic area and the matching terms, then applies location, subject, and transparency seal filters. The terms belong to Candid's Philanthropy Classification System, and AI picks them out from the description. This is the "Find relevant taxonomic terms" capability of the Candid connector, a beta integration for paid Claude plan users.